To keep its chat table tidy, a flight-rebooking assistant saves only the visible sentences from each Claude reply and discards everything else. The assistant also lets Claude call a seat-availability tool, and the developer wonders whether the trimmed history is good enough to send back.

It isn't. To continue a Messages API conversation, the application adds the response's `content` to `messages` as an `assistant` message and keeps it unchanged. Besides text, that `content` can hold `thinking` and `tool_use` blocks, and during tool use those blocks must go back exactly as they came. The next `user` message is added afterward. In Python, where `message` is the last response:

```python
messages.append({"role": "assistant", "content": message.content})
messages.append({"role": "user", "content": "Is there an earlier flight?"})
```

The chat window can still display text alone, provided the stored history keeps every block.